**Q: A coworker mentioned "easel" while we were talking about Claude Code. I assumed it was a third-party charting tool that works alongside Claude Code. Is that right?**

No, easel is part of Claude Code itself. It is a mod built into Claude Code, and its job is to draw the charts that Claude Code displays in the terminal. When you ask Claude Code for a chart, or when a chart appears beneath metrics results from a Model Context Protocol (MCP) server, easel is what produced it. Anthropic introduced easel as a new built-in mod in its changelog on November 20, 2026, listing it as available in Claude Code 2.1.330.